Marcus manages a small fund and asks Claude for a rundown of upcoming events, then realizes he hasn't said which companies he means or how far ahead to look. He wants to know what to have ready.

The first step of the catalyst-calendar skill, found in the equity-research plugin of Anthropic's anthropics/financial-services repository, is for Claude to define the coverage universe, the scope of what gets tracked. Four things are settled at this step. One is the list of companies, given as tickers or names. Another is the sector or industry focus. The third is whether to include macro events such as Fed meetings, economic data and regulatory deadlines. The last is the time horizon: the next 2 weeks, a month or a quarter. With those four answers from Marcus, the workflow moves on to gathering events for each company.